**Starting, deploying and stopping an agent session from GitHub**

Every 5 minutes a cron job looks for approved issues, and that job is `issue-poller.yml`. Invoking an AWS Bedrock AgentCore session falls to `agent-builder.yml`, with the Boto3 script `.github/scripts/invoke_agent.py` starting it. Closing the issue ends the session through `stop-agent-on-close.yml`. A push leads `deploy-preview.yml` to build and deploy to CloudFront, and changes to the CDK stack go out through `deploy-infrastructure.yml`. Those are the five GitHub Actions workflows of anthropics/riv2025-long-horizon-coding-agent-demo.